Sub-agents in the Claude Agent SDK (Python), the isolated workers a main agent invokes through the `Task` tool, do not necessarily improve every result. In the Agent SDK workshop's briefing demo, whose main agent runs `claude-sonnet-4-6`, a simple request might not feel dramatically better than it did with plain tools. The gain appears on complex requests, such as "compare Tinplate and Bucklefern Commerce Holdings on product velocity and financial health." There the main agent can spawn parallel researchers, one for each company, and synthesize their findings without drowning in raw search results.